**Expired logins and account switches in Claude Code 2.1.340**

Claude Code 2.1.340 changed what happens when accounts change underneath a session. If a Team or Enterprise login expires, Claude Code usually stops instead of continuing on a saved Console sign-in. Remote Control was changed as well: it stops when the computer signs in to a different account, and in the desktop app it starts without earlier messages that belong to another account.